**Five mistaken beliefs about Claude API tool features in Go**

Developers who use the Anthropic Go SDK sometimes carry assumptions from one tool feature to another. Three features are involved here: the MCP connector (Claude uses the tools of a remote MCP server), programmatic tool calling (a custom tool admits the code execution tool as a caller), and input examples (sample inputs attached to a custom tool).

**"All three are beta."** Only the MCP connector is. It goes through `client.Beta.Messages.New` with a `Betas` value. The other two are ordinary fields on `anthropic.ToolParam`, and they require no beta namespace and no header.

**"A tool has to choose between allowed callers and examples."** One definition can carry both. `AllowedCallers` is a `[]string`, and `InputExamples` is a `[]map[string]any`, so they sit side by side:

```go
AllowedCallers: []string{"code_execution_20260120"},
InputExamples:  []map[string]any{{"order_id": "A-1001"}},
```

**"Listing a server in `MCPServers` is the whole MCP setup."** That list supplies the URL and the name, which is half of the configuration. The same request also needs a `BetaMCPToolsetParam` in `Tools` that names the server. The toolset alone is equally incomplete.

**"The container id is optional when answering a programmatic call."** A pending call comes back as a `ToolUseBlock`, and the API rejects a follow-up request that lacks the container id.

**"A short note can accompany the tool results."** In that follow-up, the user message is limited to `tool_result` blocks. A text block next to them violates the rule.